`strictKnownMarketplaces` is the managed Claude Code setting that allowlists plugin marketplace sources, and its reach extends to claude.ai under one condition. If the key is set in the claude.ai admin console, claude.ai applies it as well when anyone in the organization adds a marketplace from a git repository on claude.ai. That check is in addition to Claude Code's own enforcement on marketplace add and on plugin install, update, refresh, and auto-update.